A blogging tool lets Claude save drafts by calling a function with the whole article as an argument. Ordinary replies stream smoothly, but whenever an article is being written the preview freezes and then the full text lands at once.

By default the Claude API buffers each tool-input parameter. The `input_json_delta` data, which carries a tool call's input in a stream, therefore comes in a single burst at the end. Setting `eager_input_streaming: true` on the tool changes that: the input is streamed while it is being generated. In TypeScript with `@anthropic-ai/sdk` 0.136.0 or later, the flag is an option of the beta helper `betaZodTool`:

```typescript
import { betaZodTool } from "@anthropic-ai/sdk/helpers/beta/zod";
import { z } from "zod";

const saveDraft = betaZodTool({
  name: "save_draft",
  description: "Save a blog post draft",
  inputSchema: z.object({ body: z.string() }),
  run: async ({ body }) => `Saved ${body.length} characters`,
  eager_input_streaming: true,
});
```

The tool is then given to `client.beta.messages.toolRunner` with `stream: true`.